Ticket sales for a large concert open next month, and Aisha, a site reliability engineer, needs confidence that the servers will come up correctly, survive failures and cope with the crowd.

Her question falls under infrastructure, one of the component types in the testing-strategy skill of Anthropic's Engineering plugin. For infrastructure, the skill recommends smoke tests, chaos engineering and load tests. Smoke tests are quick checks that the basics work. Chaos engineering means introducing failures on purpose to see how a system responds. Load tests put a system under heavy traffic. These three line up with Aisha's worries about startup, failure and demand. She can bring in the skill by asking Claude "how should we test" the ticketing infrastructure, which is one of its trigger phrases.